Yuki wrote a mod for Claude Code that reacts whenever a toast is offered. After updating, the mod starts firing at other moments too, just before Claude Code proposes a next prompt. Yuki wants to understand the extra events and filter them out.

The explanation is a change for mods in Claude Code 2.1.348: `ui.offer` now also fires before a prompt suggestion is generated. The stated purpose is that a mod can decline the suggestion.

A mod that cares only about toasts should match on the place:

```
place: "toast"
```

Matching `place: "toast"` makes the mod hear only toasts. A mod author who does want to decline prompt suggestions can use the new firing of `ui.offer`, which comes before the suggestion is generated.